A manufacturer's IT group buys its AI access through Microsoft Foundry, and an engineer there is porting a plant-safety Q&A tool written in TypeScript. The original code passes a request parameter so that a second model takes over when `claude-fable-5-2` declines, and the engineer wants the same behaviour after the move.

That parameter is `fallbacks`, the Claude API's server-side beta option that re-runs a policy-declined request on a fallback model within one call. It is unavailable on Microsoft Foundry, and equally on Amazon Bedrock and Vertex AI. It is also not listed for Claude Platform on AWS.

On all four, the alternative lives in the application: register the client-side `betaRefusalFallbackMiddleware` on the TypeScript SDK client instead of sending `fallbacks` with each request. Dropping the parameter without adding the middleware leaves the tool with no fallback, and a refused request then simply stops.